**Matching an administrative task to a Claude control: a guide to four beta features**

Anthropic's claude.com changelog lists several administrative features for organizations that use Claude. They are reached in different places and answer different needs.

*The task is to restrict the folders that people work in with Claude.* The Claude Desktop admin controls handle this. From Organization settings, an Owner can limit which workspace folders people can use with Claude. This belongs to managing Desktop settings, which Anthropic describes as in beta on Claude Enterprise.

*The task is to configure Claude Desktop without pushing a configuration to devices.* Anthropic announced that the most-used Claude Desktop settings can now be set by Owners in Organization settings, with no device management push, meaning that nothing has to be sent out through device management tooling. The same condition applies: the capability is a beta on Claude Enterprise. It extends to the most-used settings, and Owners are the role that the announcement names.

*The task is to end a member's access on current sessions while keeping the membership.* A new Admin API endpoint, in beta, ends a member's sessions and trusted devices without removing that member from the organization.

*The task is to run identity settings from a parent organization.* Centralized management at admin.claude.com, in beta, runs single sign-on, SCIM, domains, and groups from the parent organization.

The first two tasks share one location, Organization settings, and one role, Owner. The other two are reached through the Admin API and admin.claude.com respectively.